A hand-written Claude API agent that only recognizes `tool_use` and `pause_turn` will exit too early if one of its turns stops for compaction. The loop should carry on instead: add the turn's full content to the messages, skip tool execution, and call the API again. The `stop_reason` value to watch for is `compaction`, and the setting that makes it part of the loop condition is `pause_after_compaction`. The Python append is the usual one:

```python
messages.append({"role": "assistant", "content": response.content})
```